**Content capture in Cowork monitoring**

Content capture decides which content Cowork's OpenTelemetry events carry in addition to metadata, such as user prompt text, model response text, and tool inputs. Team and Enterprise organizations choose it with two settings. The **Content capture** checkboxes in **Organization settings > Data and privacy** are set once for the organization, though they aren't available to every organization yet. The `otlpContentCapture` managed configuration key, also called a device policy, is deployed to each user's device.